Three checks establish how far zero data retention reaches for a given Claude feature on Microsoft Foundry. First, see whether Anthropic's feature eligibility table marks the feature as eligible. Second, confirm in Foundry's feature support list that Foundry offers it. Third, read the documented exclusions. The checks are needed because legacy zero data retention (Legacy ZDR), once enabled on an Azure subscription, extends to eligible features and not to everything.